`morning-plant-pulse`, the overnight reporting skill in Anthropic's Claude for Manufacturing plugin, tells Claude to look for a site's dashboard before publishing anything. Claude checks the `## Dashboards` line on the Open work page first. If that yields nothing, it calls the `Artifact` tool's `list` for the exact title "<Site>: Operations Command Center". Only when both lookups come back empty does the run create a dashboard. The search is repeated on every run, because a scheduled run starts with no memory of earlier ones.